Before leaving for a month of fieldwork, a wildlife photographer named Oskar wants his accounts to keep publishing without him touching each post. The `antwork-calendar` skill, part of the Antwork plugin in the Claude marketplace, is built for planning and batch-scheduling a content calendar through Antwork. Batch-scheduling means lining up many posts in one go. As the listing describes it, the skill fills a week or month with posts across accounts and spaces them at the workspace's preferred times. For Oskar, that means asking in chat for a month of posts across his accounts, with the spacing following the preferred times of his Antwork workspace.